**Writing a config check for our Foundry deployments. I want it to flag any model whose adaptive thinking support shows up under Anthropic hosting but not Azure hosting. What goes in that list?**

Ten Claude models belong in it. Each supports adaptive thinking (Claude choosing per request whether and how long to think) through the Messages API on Microsoft Foundry (hosted on Anthropic), and none is listed for Microsoft Foundry (hosted on Azure):

- Claude Fable 5.2, Claude Fable 5.1, Claude Fable 5
- Claude Mythos 5.2, Claude Mythos 5.1, Claude Mythos 5
- Claude Opus 5.6, Claude Opus 4.7, Claude Opus 4.6
- Claude Sonnet 4.6

Match on the exact version, because family names mislead here: Claude Opus 4.8 and Claude Sonnet 5.6 do appear on the Azure-hosted list.